`.system(String)` sets a system prompt from a plain string in the Claude Java SDK, and it has one limit that matters for prompt caching: it cannot carry cache control, the marker that selects content for caching. A system prompt that is meant to be cached must be supplied as a list of `TextBlockParam` through `.systemOfTextBlockParams(...)`.

```java
.systemOfTextBlockParams(List.of(
    TextBlockParam.builder()
        .text(longSystemPrompt)
        .cacheControl(CacheControlEphemeral.builder().build())
        .build()))
```